**Should vision workarounds stay in the prompt?**

A prompt may carry extra instructions that were tuned to help an earlier Claude model with visual tasks such as reading a chart. After a move to Claude Opus 5, those prompt-side workarounds deserve a fresh test, since they may have become unnecessary. The reason is that chart, document, and diagram understanding are strengths of Claude Opus 5, as is visually replicating a UI or frontend.